**Q: "Amazon Bedrock" and "Amazon Bedrock (bedrock-runtime)" look like the same thing written twice. Is that a duplicate, and does either one get fewer Claude models for the Messages API?**

They are two separate entries, and AWS has a third one as well. Anthropic lists Amazon Bedrock, Amazon Bedrock (bedrock-runtime), and Claude Platform on AWS as individual offerings that support the Claude Messages API, the interface for prompting Claude models directly. None of the three gets a smaller model list for it. The Messages API is marked Available for all models on each of them, and it is stable on each. Messages API availability therefore doesn't separate the three AWS offerings when you decide which one to build on.